**Handover letter: what to verify before porting the C# documentation assistant to Claude Managed Agents**

To whoever picks this up,

Our C# assistant answers product questions with a Messages API loop, web fetch and `claude-sonnet-4-6`. I investigated moving it to Claude Managed Agents, and these are my findings.

The model can stay. Managed Agents supports six 4-series models: `claude-sonnet-4-6`, `claude-haiku-4-5-20251001`, `claude-opus-4-5-20251101`, `claude-opus-4-6`, `claude-opus-4-7` and `claude-opus-4-8`. Expect a beta label wherever we deploy, whether that is the Claude API, Claude Platform on AWS, Amazon Bedrock, or Claude Models on Google Cloud (Anthropic managed).

Our web fetch configuration splits in two. Today each request sets `AllowedDomains`, `MaxContentTokens` and `Citations`. The first two have a new home. In Managed Agents, `allowed_domains`, `blocked_domains`, `max_content_tokens` and `user_location` are configured one time on the `web_search` and `web_fetch` entries of the agent toolset's `configs` array, which C# and Go call `Configs`. Per-request repetition goes away.

`Citations` is the problem. It is one of three web tool fields that Managed Agents does not offer: `citations`, `max_uses` and `cache_control`, written `Citations`, `MaxUses` and `CacheControl` in C# and Go. If you check our PHP or Java utilities too, the names there are `citations`, `maxUses` and `cacheControl`. Find out how much the assistant depends on that field before committing to the port.

Background material remains ours to supply. Managed Agents gives three routes for injecting context into an agent: the system prompt, file resources and skills. We currently paste the style guide into the system prompt, and that remains possible because the same field exists on the agent definition.

Good luck,
Imani